Append-only history is the preventive measure for the Claude API's invalid thinking block signature error, the 400 `invalid_request_error` that says "The block is bound to a different conversation." An append-only history grows by adding new messages at the end, without edits to what was already sent. The error arises when a thinking block that is sent back fails the prefix check, and keeping history append-only stops new conversations from failing this way. A conversation that already holds an edit needs a separate recovery step.